Updating a CRM, going through an inbox, or editing a document on screen involves a page that is already open and accounts that are already signed in, and Anthropic points that kind of work to Claude in Chrome. Gathering research for a report or collecting this month's invoices from a vendor portal is different, because the user can delegate it and carry on with something else. For those delegated tasks, Anthropic positions Claude Cowork's built-in browser as the tool to use.